Plugins were presented by Anthropic as the standard format for Claude Code customizations going forward. The October 9, 2025 announcement stated: "Moving forward, plugins will be our standard way to bundle and share Claude Code customizations, and we'll continue to evolve the format as we add more extension points." Extension points are the means of customizing Claude Code, and those named at the time were slash commands, agents, MCP (Model Context Protocol) servers, and hooks.